**A tool list that shuffles on every call**

Lena built a Model Context Protocol (MCP) server for her company's inventory system. It gathers its tools from an unordered collection, so the same twelve tools come back in a different sequence after each restart. The team running the chat client complains that the list looks new every time and that their model prompts rarely hit the cache.

The fix is in how her server answers `tools/list`, the request that returns a server's tools. The 2026-07-28 revision of the MCP specification stated that servers SHOULD return tools from `tools/list` in a deterministic order. It gave two reasons: enabling client-side caching and improving LLM prompt cache hit rates.

This is a recommendation (SHOULD), not a hard requirement. Lena follows it by sorting the tools by name before returning them, so an unchanged set of tools always appears in the same sequence.